The clinical-trial-forecast skill in the anthropics/life-sciences repository installs nothing on the user's machine. Its scripts rely only on the Python 3 standard library. One part of a run does need outside packages: the model step, which builds the Monte Carlo simulation behind the trial's probability of success, requires numpy, scipy and pandas.